**Q: What happens in the Zoom plugin's Windows rendering example when subscribing to a remote user's video returns an error? Do I end up with an empty tile?**

The Zoom Video SDK example in anthropics/knowledge-work-plugins removes the tile. `VideoCanvasManager::SubscribeToUser()` creates a window and records it in the `m_userWindows` map before calling `subscribeWithView` on the user's canvas. Only a successful call stores the canvas in `m_userCanvases`, the map from users to canvases. When the call fails, the method logs the user's name and the error, destroys the window it just created, and erases the user from `m_userWindows`.

```cpp
if (err == ZoomVideoSDKErrors_Success) {
    m_userCanvases[user] = canvas;
    std::wcout << L"Subscribed to: " << user->getUserName() << std::endl;
} else {
    std::wcout << L"Subscribe failed for: " << user->getUserName() 
               << L" error: " << err << std::endl;
    // Cleanup on failure
    DestroyVideoWindow(hwnd);
    m_userWindows.erase(user);
}
```